Rafael, a finance director, has been asked by the engineering department to approve a new AI coding platform. His company already has a commitment with Anthropic, and he wants to know whether any of it can go toward this purchase before he opens a new budget line.

The platform is Grok Build, and it is available through Claude Marketplace. Customers who are eligible can put a portion of their Anthropic commitment toward buying it. Rafael keeps both conditions in his notes: the option depends on eligibility, and it applies to a portion of the commitment. The Grok Build listing also gives the next step: "Contact our team to find the right path for your organization." He sends that inquiry before deciding how to fund the purchase.